Users, webhooks, jobs and the organization each have tools of their own in the Livestorm plugin listed on the Claude marketplace. User tools are `livestorm_create_user`, `livestorm_delete_user` and `livestorm_get_current_user`. Webhooks are covered by `livestorm_create_webhook` and `livestorm_delete_webhook`, and jobs by `livestorm_get_job` and `livestorm_list_job_tasks`. A single tool, `livestorm_get_organization`, carries the organization in its name.